Each month, a developer at a film-subtitling studio matches timestamps by hand to work out which translation job and which agent consumed which model calls. A self-hosted Claude Managed Agents server can label the calls itself. In `inference.headers`, the file-only map of headers added to every model call, a value written as `{ from: <source> }` is filled in from the call or its session:

```yaml
inference:
  headers:
    x-call: { from: request_id }
    x-job: { from: session_id }
    x-agent: { from: agent_id }
    x-env: { from: environment_id }
```

`request_id` gives the ID of the model call, `session_id` the ID of the session, and `environment_id` the ID of the session's environment. `agent_id` gives the ID of the session's agent, and it keeps that value on a subagent's calls, so a subagent's usage is counted under the agent that owns the session.